Many IT and engineering organizations have put significant investment into tools, platforms and talent for digital transformation and still struggle to achieve tangible return on investment (ROI), according to Anthropic. Three trends are named as the obstacles: developers are becoming less productive, talent is hard to acquire and retain, and technical debt and security risks are rising. Anthropic sets out this argument in a chapter of its guide "The Code Modernization Playbook."